Survivorship bias, in the account given by the statistical-analysis skill of Anthropic's Data Analyst plugin, arises because only entities that "survived" to be in a dataset can be analyzed. Analyzing active users ignores those who churned, and analyzing successful companies ignores those that failed. The skill tells Claude to always ask: "Who is missing from this dataset, and would their inclusion change the conclusion?"